**When a plugin's connector will not connect in Claude Desktop (Claude for Government)**

A connector that arrives inside a plugin is not automatically allowed to connect in Claude Desktop under Claude for Government. It has two routes: the administrator permits **Any connector**, or the administrator chooses **Only these** and lists it, by server URL for Chat and Cowork. Both values are choices of **Member-added connectors**, an Integrations setting on the admin portal's **Config** page. Claude Desktop versions before 2.2553.0 ignore that setting, and it applies only after the agency's Config page has the **Claude Code** section.